Managed Bundles are the Claude Tag Bundles that Claude Tag itself manages, and one that it creates for a Slack channel is an example. Like any Bundle, each is a named set of access such as connectors and repositories. The Claude Tag API, in beta for Claude Enterprise organizations only, leaves managed Bundles out. An organization that has any of them won't see its full set when it calls List Bundles.